**Questions and answers: why Legora chose Claude**

**What was Legora looking for in a model?**
Legora, a legal technology company, ranked intelligence and adaptability as its priorities when it evaluated AI models. The model had to cope with complex legal workflows, and it had to stay flexible enough to evolve along with the changing needs of clients.

**Is there a measured result?**
Yes. Anthropic's customer story on Legora reports that Claude Sonnet 4 scored 18% higher on Legora's proprietary large legal evaluation set, across big complex tasks. The figure applies to that model version and to Legora's own evaluation set.

**Where did the improvement come from?**
Two areas contributed the most to Claude Sonnet 4's gains: consistency over large tasks and documents, and accuracy in following complex instructions.

**How does Legora's leadership describe the model?**
Max Junestrand, the company's CEO, said: "We have found Claude to be brilliant at instruction following, and at building agents and agentic workflows." He also named what the company considers the distinguishing quality: "Claude's exceptional intelligence is what truly sets it apart for us." These remarks are his assessment of Claude in general.

**What does adaptability mean for the people using Legora?**
By Anthropic's account, Claude's flexibility enables Legora users to create custom workflows tailored to particular legal practices and client requirements. The story contrasts this with rigid AI solutions, which force companies into predefined patterns.